Picture a Claude Messages API request whose `tools` list has two custom tools that are both called `lookup`. One of them needs a different name, for example `lookup_order`. Changing the definition in `tools` is only half of the work: every earlier call to that tool in `messages` has to switch to `lookup_order` too. While the two definitions share a name, the request fails with the 400 error `Tool names must be unique`.